A public library's reading-recommendation agent was created without complaint, and the developer ticked the task off. Later he found that it had no system prompt. His command passed some fields as flags and piped in the rest:

```sh
python3 prompt.py | ant beta:agents create --name "Book Finder" --model '{id: claude-sonnet-5-6}'
```

With Anthropic's `ant` CLI, a successful call does not show that the stdin body arrived. `ant` looks at stdin once, for at most 10 ms. When it misses the body and no required field is missing, it sends the request without that body and prints no warning.

He can inspect the result with `ant beta:agents retrieve --agent-id agent_01...`. To remove the cause, he supplies the body as a heredoc, a `< file` redirect or a bash or zsh here-string, all of which are ready at startup.